**Can I count on event order in Claude Managed Agents, i.e. the tool call always lands before the "waiting for you" event that references it?**

For subagents on the primary stream, you can't. The primary stream is the session-level event stream of a multiagent session. There, a subagent's `session.thread_status_idle` event can arrive before the `agent.tool_use`, `agent.mcp_tool_use` or `agent.custom_tool_use` events that its `stop_reason.event_ids` lists. Your client may briefly hold an ID for an event it hasn't seen. That gap matters, because a `user.tool_confirmation` for a call whose event hasn't arrived yet can return a 400 error. The way around it is to answer each call whose `evaluated_permission` is `ask` when its own event arrives. Managed Agents is in beta and needs the `managed-agents-2026-04-01` header.